The Productboard connector for Claude can be paired with a scheduled agent. According to its Claude marketplace listing, that pairing lets Claude take on recurring product ops, and the listing gives two examples: creating status updates and flagging stale features. The work draws on Productboard, the product management platform where teams capture customer feedback, plan features and initiatives, and write specs.